"Looks bad." That was the whole comment a product manager left on one of Oluwaseun's test outputs, a sales chart generated by an agent following his packaged instructions. He has no idea what to change.

Human review is a step in evaluating an Agent Skill: someone looks at each test case's actual outputs and records feedback. That feedback needs to be specific and actionable. "The chart is missing axis labels" is actionable, and "looks bad" is not. Oluwaseun should ask the reviewer to name the concrete problem for each test case, and to leave the feedback empty where the output looked fine, which marks that case as having passed review. When he then iterates on the skill, he should focus his improvements on the test cases that drew specific complaints.